After delegating a task to Claude Code in a cloud session, the user learns that it is finished through a notification. By then the remotely made changes are on GitHub, pushed to a new branch of the repository. The next steps are to look them over and, from the same interface, open a pull request, which holds everything Claude did and remains open to review and further edits.